# Code review: a CI step that messages a Claude Code cloud session

A teammate proposed this shell step, which forwards a note to a running cloud session (a Claude Code session executing on cloud infrastructure):

```bash
REPLY=$(claude -p "Integration tests failed, please investigate" \
  --cloud "$SESSION_ID" --output-format stream-json)
echo "Claude answered: $REPLY"
```

**The idea is sound.** Sending follow-ups from a CI script is one of the intended uses of `claude -p --cloud <session-id>`, along with steering a long-running session and queuing the next step while the current one finishes.

**The output format is wrong.** `--output-format stream-json` isn't supported together with `--cloud <session-id>`. Use `--output-format json`, which returns `{ok, session_id, url}` on success and `{ok: false, session_id, error}` when the send fails, for example because the session is missing or archived.

**`REPLY` will never hold an answer.** The command queues a single message and exits without waiting for Claude to respond.

**Some failures produce no JSON.** Configuration errors go to stderr as plain text, so the script can't assume there is always an object to parse. These include an unsupported provider and a disabled organization policy. `--cloud` needs a claude.ai account and the organization's `allow_remote_sessions` policy enabled, and it is unavailable when Claude Code is configured for Amazon Bedrock, Google Cloud's Agent Platform, or another third-party provider. The machine running the step must be logged in with `claude auth login`.

**Suggested version.** The message can arrive on stdin instead of as an argument:

```bash
RESULT=$(echo "Integration tests failed, please investigate" \
  | claude -p --cloud "$SESSION_ID" --output-format json)
echo "Send result: $RESULT"
```